Compaction, which replaces older conversation context with a summary, is enabled differently in two Claude Platform products. In the Messages API, threshold compaction (beta) is opt-in: a request compacts at a token threshold only if it includes a `compact_20260112` edit. In Managed Agents it is always on, compacting the session's conversation history so that the history fits the context window.